**Where Claude Code's advisor setting takes effect**

Amazon Bedrock is one example of a provider without Claude Code's server-side advisor tool, so naming an advisor model there changes nothing. Claude Platform on AWS and Claude Models on Google Cloud (Anthropic managed) have a different condition: the installed Claude Code must be v2.1.300 or newer. The setting subject to these provider rules is `advisorModel`, which selects the model that responds when Claude calls the advisor. Separately from any provider, the advisor is a deprecated feature whose shutoff starts in January 2027.